To decide whether the model has finished or wants a tool, Ravi's Model Context Protocol (MCP) server guesses from the reply text. He wants a field to branch on.

The reply to a sampling request (`sampling/createMessage`) is a `CreateMessageResult`, which proposal SEP-1577 (created 2025-09-30) updated:

```typescript
content: AssistantMessageContent | AssistantMessageContent[]
role: "assistant";
stopReason?: "endTurn" | "stopSequence" | "toolUse" | "maxToken" | string
```

Previously `content` was a single text, image or audio block, and `stopReason` was an open `string` for which the spec mentioned only `endTurn` as an example. `AssistantMessageContent` now also covers tool use blocks.

Ravi runs the requested tools on `"toolUse"`. He keeps a default branch, because the field is optional and still accepts any string for compatibility. SEP-1577 has Final status as a historical record, so he checks the names against the current MCP specification.